**A Claude Code plugin has a lockfile, yet no dependencies were installed**

Having a lockfile isn't enough for Claude Code to install a plugin's packages, since the file has to be one it can read. For npm, that means `lockfileVersion` `2` or `3`, as produced by npm 7 or later. For a text `bun.lock`, `lockfileVersion` must be `2` at most. Yarn's `yarn.lock` and pnpm's `pnpm-lock.yaml` lead to a skip, and the remedy is an npm lockfile. Either an npm lockfile or a text `bun.lock` should take the place of the uncheckable binary file, `bun.lockb`.